**Q: I'm the Owner of our Claude organization, so I should be able to flip any setting. But the Enable Claude Tag in Slack switch won't turn on, and hovering over it shows "Your organization's policy doesn't allow changing this setting." Is it a bug?**

No, and the Owner role doesn't override it. That hover text means a compliance configuration on your Claude organization is blocking Claude Tag. An Owner can't turn on the **Enable Claude Tag in Slack** switch in that state, even though Claude's reply in Slack ("A Claude admin for that organization can turn it back on in Claude admin settings.") says an admin can. Skip the switch and check which Claude organization the Slack workspace is paired to.